**Reject, discard or just report an edited history**

To make a history edit stop the request, you want the 400 that `"error"` produces. To discard the affected thinking block instead, `"drop_block"` removes it and gives `prefix_binding_mismatch` as the reason. With no value supplied, the mismatch shows up as a `thinking_mismatch_allowed` entry. Claude Sonnet 5.5 behaved this way when observed on 2026-09-29 (its `"between_tools"` thinking type has no `drop_block`), as Claude Opus 5.5 had on 2026-09-23. The Claude API field that chooses among these outcomes is `prefix_mismatch_behavior`.